Participants may be permitted other medications, supplements, complementary and alternative therapies, treatments or procedures alongside the study intervention. A protocol should specify what data is recorded about them and at which points, such as screening or all study visits, while matching the medication restrictions already listed in its inclusion/exclusion criteria. The NIH-FDA Phase 2 and 3 protocol template, carried in Anthropic's anthropics/healthcare GitHub repository, reserves Section 6.5 (Concomitant Therapy) for this, to be marked not applicable when it does not apply.